The value `taint_public_mobile_apps_blocked` alone in a role event's `action` field stands for Block unmanaged apps, while that value together with `taint_managed_mobile_apps_blocked` stands for Block all mobile apps. On Claude Enterprise plans these values appear in audit log events (`org_role_permission_added`, `org_role_permission_removed`) and in Compliance API events (`rbac_role_permission_added`, `rbac_role_permission_removed`). Such entries record that a Mobile app restriction was added to or removed from a custom role.